**The path `/v1/organizations/plugins/{plugin_id}`**

`/v1/organizations/plugins/{plugin_id}` addresses a single plugin in the Plugins API, which is available to Claude Enterprise organizations only and needs an Enterprise Admin API key. The HTTP method decides what happens:

| Method | Effect | Scope | Python SDK |
| --- | --- | --- | --- |
| `GET` | Returns the plugin | `read:plugins` | `client.organization.plugins.retrieve(...)` |
| `POST` | Changes the version members are served | `write:plugins` | `client.organization.plugins.update(...)` |
| `DELETE` | Permanently removes the plugin | `write:plugins` | `client.organization.plugins.delete(...)` |